The `.mcp.json` file of enterprise-devops, the sample Claude Code plugin in the plugin-structure skill's advanced example (plugin-dev plugin, anthropics/claude-plugins-official), has a top-level `mcpServers` object. Each named server inside it has `command`, `args` and `env` fields. Of its three servers, `kubernetes` and `github-actions` run with `node`, and `terraform` runs with `python`. One entry looks like this:

```json
{
  "mcpServers": {
    "terraform": {
      "command": "python",
      "args": ["${CLAUDE_PLUGIN_ROOT}/servers/terraform-mcp/main.py"],
      "env": {
        "TF_STATE_BUCKET": "${TF_STATE_BUCKET}",
        "AWS_REGION": "${AWS_REGION}"
      }
    }
  }
}
```